"LLM as a judge" means having another language model judge an agent's output based on fuzzy rules. In Anthropic's illustrative email agent, a separate subagent might judge the tone of drafts to see whether they fit well with the user's previous messages. Anthropic's September 2025 Claude Agent SDK article warns that the method is generally not very robust and can have heavy latency tradeoffs, but says it can be helpful for applications where any boost in performance is worth the cost.